**Staying inside the context window when logs are large**

Production log output can be extensive, while Claude's context window (the text it can take in at one time) is finite. Capping how many errors get processed at a reasonable number keeps the material within that window. Adding logic to collapse similar errors is recommended as well. Both measures are implementation considerations for automated debugging with Claude, as taught in the Claude with Amazon Bedrock course.